Checking whether one particular person has accepted an invitation to a Claude Enterprise organization doesn't require listing every invite. Given the invite's ID and a key holding `read:members`, fetch that one record and read its `status`. In Python, the SDK does it in one line:

```python
invite = client.organization.invites.retrieve("invite_01QrStUvWxYzAbCdEfGhIj")
```

The matching Admin API endpoint is `GET /v1/organizations/invites/{invite_id}`.